`/product-legal:customize` in Anthropic's claude-for-legal repository treats some edits as shared-profile changes: company name, industry, jurisdictions, practice setting and stage. Claude is told to write these to the common company profile:

```
~/.claude/plugins/config/claude-for-legal/company-profile.md
```

The skill also has Claude tell the user: "This change affects all 12 plugins — any plugin that reads your jurisdiction footprint now sees [new value]."